The `pages` parameter of Claude Code's Read tool selects a range of pages from a PDF. Claude uses it for PDFs longer than 10 pages, and one read covers at most 20 pages. The value is a range written as a string:

```
pages: "1-5"
```

Short `.pdf` files don't need the parameter, because Claude reads them whole.